**I've piled up a lot of Claude Code plugins. The ones I never touch don't cost anything, right?**

They can. A plugin that you no longer use can still add startup cost and context cost, so leftover plugins are worth cleaning up.

Claude Code points them out for you. In a session, run `/plugin`, press **Tab** to reach the **Installed** tab, and look at the **Not used recently** header. It shows unused plugins that still add startup and context cost. From there, disable or uninstall the ones you don't need: press **Space** to disable the selected plugin, or press **Enter** and choose **Uninstall** from its details menu.